**Reply to a developer: "I raised the budget and nothing restarted"**

Thanks for the report about your Claude Managed Agents session (beta). You saw `budget_reached`, raised the budget, and then received another `session.status_idle` instead of activity. That can be correct behavior.

A budget update restarts only what the budget paused. If no dynamic workflow run (the agent's multi-thread jobs), no thread and no unread ending notice is still waiting at the budget, the update starts nothing. The session confirms this with a fresh `session.status_idle` that lacks `budget_reached`. A notice held back by your own interrupt isn't counted as waiting.

You mentioned sending `user.interrupt` earlier. Runs paused that way might ignore a budget change, so send a `user.message` asking the agent to resume them. By contrast, runs paused by the budget each emit `workflow_run.status_running` after you raise or remove it, even those with no working thread, and the session goes back to `running` unless a call is waiting on your client.

Next time, check the cause before acting, because `workflow_run.status_idle` doesn't name one:
1. Read the session's `stop_reason`. `budget_reached` means the budget.
2. If it says `requires_action`, search for a `session.thread_status_idle` whose `stop_reason` is `budget_reached`, sent by one of the session's threads.
3. Alternatively, set the session's `usage.list_cost` against its budget.

You also asked which run used the money. The session's usage and budget include every model request that its runs make, but the run events hold no figures. Read the `usage` that each of the run's threads reports.